**Q: How do I call the ip-legal portfolio skill, and where does it keep its data?**

In Anthropic's claude-for-legal repository, the portfolio skill of the ip-legal plugin is invoked as `/ip-legal:portfolio`. Its argument hint is `[--report [--days N] | --add | --update | --audit]`, so you choose between reporting deadlines, adding an asset, updating one, or auditing the portfolio:

```
/ip-legal:portfolio --report --days 180
/ip-legal:portfolio --add
/ip-legal:portfolio --update
/ip-legal:portfolio --audit
```

The skill's data is the register, a YAML file of tracked IP assets. It reads that file from `~/.claude/plugins/config/claude-for-legal/ip-legal/portfolio.yaml`.